Follow-up reminders, reusable Snippets and team comments on emails are available from Claude through a marketplace plugin. The same plugin covers searching inboxes and calendars, drafting replies, sending email, scheduling events and checking Read Statuses, which relate to whether a message has been opened. These tasks come from the listing for Superhuman Mail, an email and calendar assistant for Gmail and Outlook.